**I've always sent `temperature: 0.7` to Claude. It's within 0 to 1, so why a 400 after moving to API version `2026-10-21`?**

The 0.0 to 1.0 range is the rule for Claude API version `2023-06-01`, where an invalid `temperature` value returns a 400. Version `2026-10-21` is stricter: any `temperature`, `top_p` or `top_k` returns a 400, on every model and regardless of value. Delete all three from your request.

Staying on the older version doesn't always help. Claude Opus 5.6, Claude Sonnet 5.6, Claude Opus 5.5, Claude Opus 5, Fable 5/5.1/5.2, Opus 4.8 and Opus 4.7 have removed these parameters and return 400 for them. Claude Sonnet 5.6 can accept a default value before version `2026-10-21`.